**Questions to ask AWS before relying on zero data retention**

Two checks with AWS come before treating Claude Opus 5.6 on Amazon Bedrock as running with zero data retention. Ask whether zero data retention is turned on for your account. If an Amazon S3 bucket is already connected, also ask whether this model's data goes to it. A bucket is not a prerequisite, and different requirements apply under the Cyber Verification Program. What can qualify your own use of the model for zero data retention is being eligible for Enterprise Frontier Safeguards on Amazon Bedrock.